**Usage accounting for thinking blocks read from cache**

A thinking block is the part of a Claude response that carries the model's reasoning. When it is passed back in an earlier assistant turn and then read from the prompt cache, the Claude API counts its tokens as input tokens in the usage metrics. Being cached does not remove it from the count. Cost calculations and token budgets for conversations that combine thinking with prompt caching need to include these tokens.